**Letting the person choose the document**

A staff member planning a spring workshop knows exactly which agenda lists the sessions that need rooms. With a search tool on the company's MCP server, Claude would be left to determine the intended agenda; pasting or describing it would cost the staff member time. Selecting the agenda from a menu in the Claude app and writing "Book a room for each session" avoids both problems, because the agenda arrives with the message. Data offered for attaching in this way is an MCP resource.